**Finding out whether an administrator's lock blocks a Claude Code skill's hooks**

Suppose a skill's frontmatter hooks are missing from a Claude Code session and you suspect that your organization limits hooks to plugins and managed settings. Your administrator can say whether `strictPluginOnlyCustomization`, the managed setting behind that lock, covers hooks. Before asking, see whether enterprise settings apply to you at all. The sign is the entry `Enterprise managed settings` on the `Setting sources` line, and the command that displays this line in a session is `/status`.